**The persisted strip**

A persisted strip is a removal of thinking blocks that the harness records, so every later Claude API request carries the same stripped history. On models with preserved thinking, such as Claude Sonnet 5.5, every strip needs this treatment; otherwise later requests send the refused blocks again. The record has to hold permanently as well. Thinking generated while a block was missing is checked against a history without that block, and putting the block back invalidates it.